Safety screening metadata consists of records derived from Anthropic's automated safety scans, such as pattern identifiers and match indicators. It is not conversation content. For customers with customer-managed encryption keys (CMEK), this metadata is retained under Anthropic-managed encryption, outside the customer's key, and it remains readable after the key is revoked.